**Q: If our inference hooks server goes down, Claude just stops answering everyone until it's back, correct? I assumed it fails closed.**

Not by default. With inference hooks on Claude Enterprise, the default is that the request goes ahead without a check.

The setting that governs this is "Failure handling." It decides the outcome in three situations: the policy server your organization hosts can't be reached, it returns an error, or it doesn't answer in time. Normally Claude waits for your server's allow or deny before generating a response, but under the default failure behavior an outage means prompts proceed without your policy being applied. To fail closed, set "Mode" to "Block the request" under "Failure handling."